**Q: So does Claude do literally everything in Caylent Accelerate, with no scripts or people involved?**

No. Caylent, the AWS consultancy that built the Accelerate agentic delivery system, deliberately splits the work three ways. In the team's words, "Deterministic scripts handle precision tasks." The team continued: "Claude handles everything requiring reasoning, judgment, or language, which is most of the work."

People are the third part: Caylent's engineers validate edge cases and the final output. Claude therefore carries the largest share by Caylent's description, while scripts and engineers each keep a defined job.